**Q: I've just connected my Mercury account to Claude, and I'm pretty new to this. My understanding is that I should still check what Claude tells me before I act on it. Is that the official advice?**

Yes, that matches the warning on the Mercury plugin's page in the Claude marketplace. The wording is: "AI-generated responses and suggested actions may vary and are not guaranteed. Please review outputs before taking action." The warning covers both the answers you get and the actions that are suggested to you. If Claude analyzes your cash flow, proposes a category for a transaction, or suggests a payment, review that output before you act on it.